A catch-all category is where traditional machine learning systems frequently drop support tickets that are unusual or open to more than one reading, when they do not simply misclassify them. Tickets that are misrouted or left unclassified then need manual intervention. Better interpretation of context and nuance can potentially shrink the number of such tickets, and Claude's natural language processing capabilities offer that, making Claude a fit for teams that want stronger handling of edge cases.